Above the front desk of a makerspace hangs a small screen meant to show "working" or "ready" for the agent that plans the week's workshop schedule. Its developer reads the Claude Managed Agents live feed over raw HTTP and needs to know which lines to pick out.

The feed is the server-sent events (SSE) stream at `/v1/sessions/$SESSION_ID/events/stream` (beta header `managed-agents-2026-04-01`). Every event has two lines: `event:` names the type, and `data:` holds JSON with `type`, an `id` starting with `sevt_`, and `processed_at`. A typical run goes from `session.status_running` to `agent.message` to `session.status_idle`:

```
event: session.status_running
data: {"type":"session.status_running","id":"sevt_...","processed_at":"..."}

event: agent.message
data: {"type":"agent.message","id":"sevt_...","content":[{"type":"text","text":"I'll review..."}],"processed_at":"..."}

event: session.status_idle
data: {"type":"session.status_idle","id":"sevt_...","stop_reason":{"type":"end_turn"},"processed_at":"..."}
```

The screen should check `stop_reason` before showing "ready", because `requires_action` means the session is waiting on the client.